The `evaluation` field on Claude Managed Agents (beta) tool use events names the permission policy that produced a call's outcome, but events recorded before the field was introduced omit it. For those older events, infer the policy from `evaluated_permission`, the outcome field. Read the event as `always_allow` when the value is `"allow"`, and read it as `always_ask` when the value is `"ask"`.